**I'm new to RAG. People will be looking things up by exact codes like ticket or incident numbers, and my embedding search keeps missing them. What should I add?**

Add lexical search using a technique called BM25, and combine it with the semantic search you already have. Lexical search is classic text search that matches exact terms, which suits an identifier such as "INC-2023-Q4-011". Semantic search focuses on meaning, so it can overlook the chunks where the exact string appears.

This combination is the solution that Anthropic's Claude with Google Cloud's Vertex AI course teaches for retrieval-augmented generation (RAG) pipelines needing precise term matching. You don't throw away the embeddings: both searches run, and their results are merged.